A coding bootcamp instructor pays for Claude Code per token and expects students to ask many small questions. She wants a rough idea of what each one costs compared with a large request.

Kashyap Coimbatore Murali's Claude Code ROI guide gives estimates for pay-per-token API users. For simple development tasks on Haiku (the guide's API price list names Haiku 3.5), such as quick questions, simple functions and code snippets, it estimated:

- 200-500 input tokens
- 10-50 output tokens
- $0.0001-0.0003 per simple query

The author also reported two real examples from his usage data: a simple "hello world" cost $0.0003, while a complex architectural analysis cost $0.34. These are the guide's figures rather than fixed prices, since it describes Claude Code costs as varying with usage patterns and model.